A copy-pasted "Thanks for the 5 stars!" sitting under fourteen reviews in a row tells every reader that the business's responses are automated. To avoid that impression, Claude is directed to thank a happy customer for whatever detail that customer actually raised, keeping the reply brief, particular and plainly human. This guidance on positive reviews comes from review-reputation, a skill in the Small Business plugin that Anthropic publishes in the anthropics/knowledge-work-plugins repository.